`client.messages.batches.create(requests=[...])` is the Anthropic Python SDK method that creates a Message Batch, a group of Claude API requests processed asynchronously. Each item is a `Request` with a `custom_id` and `params`. The returned object exposes `id` and `processing_status`.

```python
import anthropic
from anthropic.types.message_create_params import MessageCreateParamsNonStreaming
from anthropic.types.messages.batch_create_params import Request

client = anthropic.Anthropic()

message_batch = client.messages.batches.create(
    requests=[
        Request(
            custom_id="request-1",
            params=MessageCreateParamsNonStreaming(
                model="claude-opus-5-6",
                max_tokens=16000,
                messages=[{"role": "user", "content": "Summarize climate change impacts"}]
            )
        ),
    ]
)
print(message_batch.id, message_batch.processing_status)
```